**Questions and answers: where HubSpot users keep their context for Claude Cowork**

Claude Cowork gives Claude access to a user's local files for autonomous task completion. Several HubSpot leaders, speaking to Anthropic, treated the context they supply as central to the results.

*Why does context matter so much?*
Jon Blackwell, Manager of Business Systems, put it directly: "The more context Claude has, the more useful its outputs will be." Blackwell's setup advice includes a thorough personal context file alongside connections, relevant pre-built skills and settings that suit the workflow, and likens the whole exercise to onboarding a new teammate.

*What did context cost before Cowork?*
For Tim B., Principal AI Technical Specialist, it was the bigger hidden cost. Each session required manually uploading docs and re-establishing context. With Cowork, a single local folder holds everything for the entire build.

*Can the same context serve more than one Claude product?*
Sejal Parikh, Staff Product Manager, keeps context in an Obsidian vault and moves between Claude Code and Cowork without losing anything. Parikh also uses a writing style guide skill so drafts keep Parikh's own voice.

*How much investment does it deserve?*
Daniel Jacobson, Director of Product Management for Developer Products, advised treating personal and team knowledge bases as architecture. Jacobson claimed that information scaffolding improvements "often compound as much as, or more than, model improvements," and warned that the magic of week one gives way to disappointment by week five for those who did not invest in scaffolding.

*How did HubSpot PMs learn from one another's setups?*
Kolin Koehl, Sr. Director of Product Management and GM of Service Hub, said that after the rollout PMs posted demos of their "Cowork brain" setups and workflows in a Slack channel for AI experiments, and that "The learning was contagious."